The server-side `fallbacks` parameter belongs in new code for Claude Fable 5.2 (`claude-fable-5-2`) by default. It requests a refusal fallback, a model to turn to when the request is refused. The Claude API treats fallbacks as opt-in: a request sent without them simply stops at the refusal. In the Anthropic Ruby SDK, the parameter is a beta feature, and it applies on providers that have server-side support.

```ruby
client.beta.messages.create(
  model: :"claude-fable-5-2",
  max_tokens: 16000,
  fallbacks: [{model: "claude-opus-4-8"}],
  messages: [{ role: "user", content: "Outline this report" }],
  betas: ["server-side-fallback-2026-07-01"]
)
```